**My process exited while a task was still going. When I pick the session up again, how do I recognize the notification for that leftover task?**

Check the `reason` field on the `task_notification` message. Claude Agent SDK for TypeScript 0.3.337 added two things to the `task_notification` that closes a task left unfinished by an earlier process. The first is this reason:

```ts
reason: "unfinished_at_resume"
```

The second is `task_type`, carried on the same message. Matching on `"unfinished_at_resume"` lets your app separate these leftover tasks from other task notifications. Both additions require SDK version 0.3.337 or newer.